**Q: I assume canva-creator settles on a template once and doesn't make me choose again for every post. Correct?**

Mostly, yes. The skill, part of Anthropic's small-business plugin, resolves the Canva template once per session and uses it across calendar rows, unless the calendar mixes asset types.

How it finds the template depends on your Canva tier. On Enterprise, Claude calls `GET /v1/brand-templates`, filtered by asset type. On Pro or Teams, it searches your designs by the template's name:

```
GET /v1/designs?ownership=any&query={template name}
```

Claude then surfaces the top 3 results and has you confirm one before generating anything.